Inference hooks put Anthropic in the role of client and the Claude Enterprise organization in the role of server. When a user submits a prompt on a governed surface, Anthropic calls the organization's AI security server, an HTTPS service operated by the organization or its security vendor. The call is inline: it happens before inference runs, and Anthropic waits for an allow or deny verdict within the verdict timeout that the organization configures, which is 5 seconds by default.